**I just started 1L, and my roommate is a 3L deep in bar prep. We both use the claude-for-legal law-student plugin. Am I right that its case briefing should go deeper for me than for her?**

Yes. The `/case-brief` skill in the law-student plugin of Anthropic's claude-for-legal repository sets brief depth partly by where a student is in law school. A 1L who is still learning to read cases gets fuller briefs, while a 3L doing bar prep gets rules only. The skill also tells Claude to match the format each student has recorded in `~/.claude/plugins/config/claude-for-legal/law-student/CLAUDE.md`, since some students prefer a single line with rule and citation and others prefer full treatment.